Getting the insights they needed once demanded that many Shopify merchants learn a query language in depth, according to Andrew McNamara, Shopify's Vice-President & Head of Machine Learning. Anthropic's case study on Shopify treats that requirement as a barrier standing between merchants and data-driven decisions, and presents the Claude-powered assistant Sidekick as the response to it. The language merchants had to learn is Shopify's own query language, ShopifyQL.